**Can members get a version that the pipeline never promoted?**

Yes, by one route. If an administrator in your Claude Enterprise organization saves a version of the plugin in claude.ai, that version may end up served even though your release pipeline has fixed the served version through the Plugins API. Builds uploaded by the pipeline itself cannot slip through in this way, because they always stay unserved until promoted. The mechanism with this uneven coverage is the pin, shown on the plugin object as `served_version_pinned`.